# The Domain Endpoints of the Claude Tag API

The Claude Tag API is in beta and is open only to Claude Enterprise organizations. Among the things it manages are the domain entries of a Claude Tag Bundle. A domain entry is a rule that selects outgoing requests and either allows or blocks them. The API reference and the error messages use the name "Bundle Domain" for such an entry, so the two terms mean the same object.

Every call to these endpoints carries an Enterprise Admin API key and the Claude Tag API headers. The beta header value is `experimental-claude-tag-2026-10-21`.

All five endpoints hang off one base URL, which names the Bundle:

```
https://api.anthropic.com/v1/organizations/claude_tag/bundles/{bundle_id}
```

| Goal | Request | What comes back |
| --- | --- | --- |
| Add an entry | `POST /domains` | The new entry |
| List the Bundle's entries | `GET /domains` | A paginated list |
| Read one entry | `GET /domains/{domain_id}` | That entry |
| Change an entry | `POST /domains/{domain_id}` | The updated entry |
| Remove an entry | `DELETE /domains/{domain_id}` | Its ID, in `bundle_domain_id` |

Both adding and updating use `POST`; the presence of `{domain_id}` in the path tells them apart.

An add request has two required objects. The `match` object says which requests the entry applies to, and the `action` object is either `{"type": "allow"}` or `{"type": "block"}`:

```json
{
  "match": {"hosts": ["example.com"]},
  "action": {"type": "allow"}
}
```

The entry returned by the API repeats `match` and `action` and adds more fields. Its `type` is always `bundle_domain`, its `id` begins with `apr_`, and `bundle_id` identifies the Bundle. The boolean `read_only` is `true` for a read-only entry. Two RFC 3339 timestamps, `created_at` and `updated_at`, record when the entry was added and when it last changed.